**Running, paused, ended: comparing workflow run states in Claude Managed Agents (beta)**

A dynamic workflow run is started by an agent inside a session and does its work on threads that the server creates. Its state changes what the session reports to the client.

| Run state | Is the run open? | What the session does |
|---|---|---|
| Running | Yes | Stays `running`, with one exception described below |
| Paused (for example by your interrupt) | Yes | Is not held in `running`, so it can go idle |
| Ended while the session lives on | No | The agent takes a turn on the run's ending notice |
| Ended by archiving or terminating the session | No | No notice and no agent turn; `session.status_terminated` follows |

**The exception.** While a run is running, the one `session.status_idle` you can receive has `requires_action`. It comes when no thread is working and one thread waits on your client.

**The trap in the second row.** A paused run is unfinished work. A client that leaves its loop at an idle without looking for open runs can exit too early.

**Outcomes.** In a session with an outcome defined, evaluations don't start during the first state. The agent's turn on the ending notice, in the third row, can start one.

**Telling the first two rows apart.** Look at the open run's newest status event, if it has one yet: `workflow_run.status_running` or `workflow_run.status_idle`. Read it with care. The running event is no proof that any thread is at work, and a run paused after an interrupt might still appear as running.